**Q: Why would Claude Code spend move around from month to month, and what does its token metric let me break down?**

Kashyap Coimbatore Murali's Claude Code ROI guide (anthropics/claude-code-monitoring-guide) explains that, unlike fixed subscription tools, Claude Code has variable costs that depend on usage patterns. To see where those costs come from, the guide points to the telemetry metric `claude_code.token.usage`, which it breaks down three ways. Input tokens are the code you provide for analysis. Output tokens are the code Claude generates. Model type is the third dimension, and it matters because different models have different costs. The guide then looks at usage patterns by plan type, separating Pro and Max subscription users from API users who pay per token.